**Q: Apart from the Chunk agent, did CircleCI build any internal AI tools worth knowing about?**

Yes. Anthropic's CircleCI case study, in describing how CircleCI's engineers adopted Claude Code, reports that one team built an AI-powered system for reviewing pull requests (PRs). The PR review system does four things: it scans for code issues, analyzes downstream SQL dependencies, flags query optimizations and generates impact summaries. It deployed in weeks. Previously, a project like it would have required multiple quarters, and the case study lists it as an example of multi-quarter internal projects that CircleCI completed in weeks with Claude.